**Is it true that Anthropic's safety approach was part of why YMCA South Australia picked Claude?**

Yes. Anthropic's case study says values alignment mattered as YMCA South Australia evaluated how to scale its AI use responsibly. The organization handles sensitive data across children's services, health programs and employment records. Not all of that data touches AI tools, but it wanted confidence that its AI platform had a governance framework matching its own obligations.

Devan Seamans, its Head of Marketing and Technology, put it this way: "Anthropic's approach to safety and the enterprise controls they've invested in gave us confidence to build on the platform."